A build engineer automates work with Claude Code and has three questions. Do timed jobs come back when she reopens a session? Can a shell command be given an enormous time limit? Can unattended runs be tied to the traces her pipeline already produces?

Claude Code 2.1.110 touched all three. Reopening a session with `--resume` or `--continue` resurrects scheduled tasks, provided they have not expired.

The Bash tool began enforcing its documented maximum timeout. It had previously accepted arbitrarily large values, so an oversized limit no longer gets past the maximum.

SDK and headless sessions began reading `TRACEPARENT` and `TRACESTATE` from the environment for distributed trace linking. She sets those variables in the environment that launches the session, and Claude Code reads them from there.